**Three practices for untrusted output in async tool agents**

Three practices complement code-level checks in Claude API agents with async tools. Treat all tool output as untrusted. Say where third-party text came from. Escape angle brackets in third-party text, unless Claude must see that text exactly. They exist because checks in your own code, which tool output can't get past, still leave some room: injected text can change which approved step or listed value Claude uses, and when. Applying all three lowers that risk but doesn't remove it.